**Q: Beginner question, sorry. Every dynamic workflows example I find calls `agents.create()`, but my team uses `ant apply` agent files. Where would the `multiagent` part live?**

It lives in the file's YAML frontmatter, and the block itself doesn't change. In Claude Managed Agents (beta), `multiagent` is the agent setting that enables delegation features such as dynamic workflows. The Python SDK call passes it like this:

```python
multiagent={"type": "multiagent_20261001", "workflows": {"type": "enabled"}},
```

Written as frontmatter in an `ant apply` agent file, the same keys and values read:

```yaml
multiagent:
  type: multiagent_20261001
  workflows:
    type: enabled
```

Workflows default to enabled on the `multiagent_20261001` type, though you should still write the setting out. Whichever way you define the agent, give its system prompt a line that says when to start a workflow run.